A two-person game studio is getting ready to show its fantasy adventure to publishers. The lead developer wants to know whether a dark purple, cosmic slide style fits that kind of meeting.

The style he has in mind is Midnight Galaxy, a theme in the theme-factory skill from Anthropic's anthropics/skills repository. Its file has a "Best Used For" list that names five settings: the entertainment industry, gaming presentations, nightlife venues, luxury brands and creative agencies.

Gaming presentations are on that list, so his pitch is one of the uses that the theme-factory skill recommends for this theme. The same list would cover a film company, a club, a high-end label or a design agency weighing the same choice. He can check it in `skills/theme-factory/themes/midnight-galaxy.md`.